# Decision guide: testing Claude on Amazon Bedrock with `ant` or cURL

Both Anthropic's `ant` CLI and cURL can send a request to Claude on Amazon Bedrock's `bedrock-runtime` endpoint. The model you want to test determines how much extra work each needs.

**For Claude Opus 5.6, `ant` is a short command.** With the latest version, set `ANTHROPIC_BEDROCK_REGION` or use the `--bedrock-region` flag:

```bash
ANTHROPIC_BEDROCK_REGION=us-west-2 ant messages create \
  --model global.anthropic.claude-opus-5-6 \
  --max-tokens 1024 \
  --message '{role: user, content: "Hello, world"}'
```

Beforehand, run `ant auth status` under that same region setting. An `(active)` mark on the `Bedrock` row confirms where the request will go.

**For models numbered 4.6 or lower, plan for the API version.** `ant` defaults to `2026-10-21`, which these models don't support on Bedrock. To call Claude Opus 4.6, for example, feed `ant` a request body on stdin that sets `anthropic_version` to `bedrock-2023-05-31`. With cURL you write the JSON body yourself, so you include that field there.

**For model IDs with a colon, check your cURL version.** An ID such as `global.anthropic.claude-sonnet-4-5-20250929-v1:0` (Claude Sonnet 4.5, deprecated) ends up in the SigV4-signed URL path. Use cURL 8.9.0 or newer, which handles the signature for that path properly.

**For Covered Models, the tool makes no difference.** These models, Claude Opus 5.6 among them, have a data retention requirement. Confirm that you satisfy it before the first call from either tool.